"† flagged by [platform] for discussion; not a recommendation" is the line that explains a dagger in an advisor's meeting prep doc. The † marks a platform's fund idea or flag (fund health or a risk flag, for instance) in the proposed agenda, the talking points or the draft action items. Such an item is written as a discussion topic and never as a step to review, swap, trim or sell the holding. The convention belongs to `/pre-meeting`, a skill in Anthropic's Claude for Financial Advisors plugin.